**Q: After bumping the Anthropic Rust SDK, `extra_fields()` and `field()` are gone from the types. How do I read a field the SDK doesn't model?**

Both methods were removed from the types in version 0.3.0 of the Anthropic SDK for Rust (2026-12-18). There are two replacements for reading a field the SDK doesn't know. One converts the value to JSON and indexes it by name:

```rust
serde_json::to_value(&value)?["name"]
```

The other is to call `unvalidated()` on the call. Your program then needs the `serde_json` crate. The data itself hasn't been dropped: unknown fields are still kept, and they are sent back with the value.